**When `external_storage.failed` misses a failure because of timing**

`external_storage.failed`, an event from Claude API organization webhooks (beta), reports that a customer-owned storage bucket failed Anthropic's daily check. Two timing cases can hide it. If writes fail and work again between two checks, you might miss both it and `external_storage.recovered`, and the bucket's `status.healthy` field stays unchanged. If the bucket failed before you added these events to an endpoint, you might miss `external_storage.failed`, while `status.healthy` is `false`.